Claude Code can read and understand your codebase. Because of this, you can ask it to explain how a feature works or to trace a bug throughout your code. As Anthropic's agentic coding tool, Claude Code has direct access to the project's files, so you do not need to paste the relevant code into a conversation before asking.